Imagine that someone archives the environment used by a scheduled Claude Managed Agents deployment. A scheduled run then fails with a non-recoverable error, and the deployment pauses on its own. A missing environment or an archived subagent has the same effect, whereas a rate limit or another recoverable failure leaves the deployment unpaused. Your endpoint learns of the automatic pause through `deployment.paused`, the same webhook that a requested pause produces. Once the schedule resumes, `deployment.unpaused` is emitted.